The Claude Team plan, as Anthropic lists it on the Claude Code product page, is for teams of 2 to 150 and costs $20 per seat per month if billed annually. It provides Claude Code, Anthropic's coding product, for every seat, along with self-serve seat management and up to $500 per month in pooled API credits. Usage limits apply, and the listed price does not include applicable tax. Prices and plans are subject to change at Anthropic's discretion.